**Q: I build on the Claude API and would like to choose when a long conversation gets summarized. Has Anthropic shipped anything for that?**

Yes. On September 14, 2026, Anthropic announced on-demand compaction in beta on the Claude API. Compaction here means replacing a set of messages with a summary of them. The on-demand version lets your application decide when that summary is made, instead of waiting until the conversation hits a limit.

You trigger it by sending the top-level `compaction` parameter. The API responds with a signed compaction block that summarizes the messages you sent, and you send that block first on later requests, in place of those messages. As announced, the beta covers select models and uses the `compact-2026-09-04` header.